**Orchestration mode off, `Workflow` tool still defined. When is it allowed to fire?**

In Anthropic's orchestration mode example for the Claude API (Python version), `Workflow` is the custom tool that runs subtasks as parallel agents. Its description carries an opt-in rule with two triggers:

```python
"Opt-in: only use this tool when the user explicitly asks for a workflow, or when a "
"system message confirms that orchestration mode is on.\n\n"
```

With the mode off, the second trigger is absent, so the rule permits the tool only when the user explicitly asks for a workflow. Turning the mode on means sending a mid-conversation system message that confirms it. Check which models and platforms support those messages before relying on that trigger. The mode is not an API parameter; the rule is text in the tool description.